**Does this eval still describe the live app?**

Someone revised a tool definition in a shipped Claude API agent, and nobody is sure whether the eval picked up the edit. Placing the two setups side by side settles it. Tool definitions are one of five things to compare; the others are the model version, the scaffolding, the sampling parameters and the system prompt. Diffing all five against the version that really ships is the check that the eval config matches the production config.